**My extraction job has run hourly for a week. Is the schema recompiling every day?** *I assumed the 24-hour cache on Claude Haiku 4.5 starts counting when the schema is first compiled.*

The clock runs from the last use, not from the first compilation. For structured outputs on Claude Haiku 4.5, Claude Mythos Preview and other models numbered 5.5 or lower, the Claude API compiles your JSON schema into a grammar and caches it for 24 hours after the most recent request that used it. An hourly job keeps landing inside that window, and those repeat requests are much faster than the first.

Caching is automatic. What invalidates it is a change to the schema's structure or, in a request that combines structured outputs with tool use, a change to the set of tools.